**Sources of a `claude_proj_` ID**

`claude_proj_` IDs identify classic claude.ai projects, the kind that bundles chats, in requests to the beta Admin API for project tags. Project tags are the labels that group Claude Enterprise usage and cost. Three places provide the ID:

- a CSV export in claude.ai
- the Analytics API
- the Compliance API

The project's claude.ai URL is not among them, since it shows another ID. To use the Analytics API for this, the Enterprise Admin API key needs the `read:analytics` scope, and scopes can't be added to a key later.